**How do I make sure Claude stays off in a Slack channel that Terraform manages through Claude Tag?**

State it explicitly inside the resource's `settings`:

```hcl
enabled = false
```

Omitting the line is risky, because the Anthropic Terraform provider clears an omitted `enabled`, and Claude is on when no settings level sets it. The outcome depends on what was stored and what is inherited:

- A cleared `false` turns Claude on, unless the inherited value is `false`.
- A cleared `true` turns Claude off if the inherited value is `false`.

An omission can therefore flip Claude in either direction, on channel and workspace resources alike. This applies to the Claude Tag API beta, which only Claude Enterprise organizations can use.